Two different goals in Claude for Outlook call for two different pins. If you want the Claude pane, where you chat with the add-in, to remain open as you go from email to email, use the pin icon at the top of that pane. If you only want the Claude button to stay visible on the ribbon and the action bar, use the Pin command found under More apps. The second does not do the work of the first.